Lena switches between two codebases in the Code part of Claude Desktop: a throwaway prototype and her employer's billing service. She once changed the permission mode while in the prototype, then found that her pick had become the default across the whole machine. After that she rechecked the mode each time she changed folders.

Claude Desktop v1.26832.0 (2026-08-06) changed this behavior. A permission-mode pick now applies to the folder where it was made, and it no longer turns into a machine-wide default. On that version or later, Lena can choose one mode in the prototype folder and a different one in the billing folder, and the first choice does not spill into the second. If she wants a particular mode in several folders, she picks it in each of them.